A skill located by path and a toolset with a default permission policy both show up in the sample agent of a Managed Agents session on Amazon Bedrock. The skill is written `{"path": "/opt/company-skills", "type": "sandbox_path"}` and sits in `skills`. The policy is written `"permission_policy": {"type": "always_ask"}` and shares a `default_config` with `"enabled": true`. That `default_config`, together with `configs`, belongs to the `agent_toolset_20260401` entry in `tools`. The example comes from the response of Get Session (Amazon Bedrock), a beta Claude API endpoint.